If the credential for a job gets dropped on the way, will the agent carry on with blank notes and give bad advice? A sailing club's developer asks this while writing the code that passes jobs to the worker behind the club's race-planning assistant.

In Claude Managed Agents (beta) self-hosted sandboxes, it won't carry on. Each job is a work item, and a work item carries a `secret` (`Secret` in C# and Go). While memory support is enabled on the worker, a work item that arrives without its `secret`, for a session with memory stores attached, fails rather than running without memory.

Because the club's own code launches the worker, it must forward the work item's secret to it. Disabling memory support is no fix: that worker downloads no stores, although the system prompt still describes them.